An employee may ask about "the 0142 job" while the code behind a tool expects a full job number in MEG-YYYY-NNNN format. In a Claude Academy example built on the Claude Messages API, Claude is told to normalize such a partial number to the full format before calling the project lookup tool. Claude is also told to pass the `fields` parameter so that it fetches only the fields the question needs, not the whole record. Both instructions for preparing inputs are written in the tool's `description`.